A cost accountant reviewing an outgoing request for supplier prices sees an annual consumption number and asks where it came from. Last time, someone added up purchase rows by eye and copied the total wrong.

In Anthropic's Claude for Manufacturing plugin, the `supplier-quote-request` skill has Claude total usage in code. Four values are computed over the rows: units consumed, number of purchase orders, number of receipts, and the window they span. Each one is then listed in the figures block, the record of computed numbers defined in `../../shared/computed-figures.md`, together with the filter that selected the rows and its as-of date. The accountant can therefore see which rows were counted and how current they were. The skill's reason is that "a supplier prices against this number; it is not one to retype."